**Build once, then only add**

A request builder that regenerates `system` and `tools` on every call risks changing what earlier thinking blocks were about, which matters on Claude models with preserved thinking such as Claude Fable 5.1. The safer pattern constructs both when the conversation starts and resends the identical copy each time. Anything new goes into a message added at the end, and that message is not taken out or relocated later. These two practices are the second and third habits of an append-only integration with the Claude API.